`chatTabEnabled` and `chatAdvancedFileAnalysisEnabled` are two boolean MDM keys in Claude Desktop's managed configuration. The first allows the Chat tab and arrived in v1.13576.0 (2026-06-16). The second controls advanced file analysis and followed in v1.14271.0 (2026-06-18). In JSON for local-file or bootstrap remote configuration they are `chatSurface.enabled` and `chatSurface.advancedFileAnalysis`. Both left Beta in v1.21459.0 (2026-07-14), which kept availability and defaults unchanged, with both features still opt-in.

```json
{
  "chatSurface": {
    "enabled": "<boolean>",
    "advancedFileAnalysis": "<boolean>"
  }
}
```